**We have production, staging and development workloads on AWS, all calling Claude. Fewer objects seems tidier, so should I widen one federation rule to cover the lot?**

Create three rules. With Workload Identity Federation on AWS, each environment should get a distinct federation rule, rather than one `subject_prefix` stretched across production, staging and development.

Then lock each rule's `match` block, the part that selects which identity tokens qualify, to the narrowest scope that fits. For an IAM role, use the full ARN `arn:aws:iam::<account>:role/<role-name>` without a trailing `*`. For an EKS pod, use the exact `system:serviceaccount:<namespace>:<name>` value, again with no `*`.